From months to hours: that is the change Anthropic describes in the time separating a vulnerability from its exploit. Anthropic attributes the shrinking timeline to frontier AI models and puts the marginal cost at a level "measured in dollars." The claim supports a broader argument that perimeter-based defenses cannot keep pace with modern threats, and it comes from Anthropic's guide "Zero Trust for AI agents."